An administrator at a large retailer sees some requests to the Claude apps gateway fail with `431`. He assumes the header allowance is too small, sets `limits.max_request_header_bytes` to a value well above 256 KiB, restarts the gateway, and finds that nothing has changed.

The key works in one direction only. The gateway limits a request's total headers to 256 KiB, and `limits.max_request_header_bytes`, which is unset by default, can lower that limit but never raise it. A value above 256 KiB has no effect. Any request whose headers exceed the limit in force gets `431`.

His first check is whether `gateway.yaml` previously held a lower value, because removing a lower value restores the 256 KiB limit. If the key was unset and requests still return `431`, the requests carry more than 256 KiB of headers, and this key can't admit them.